**What exactly is "thinking" on the Claude API, and should I just switch it off to make my app faster?**

Thinking is the reasoning a Claude model writes before and between its answers and tool calls. Switching it off by default is a poor idea, because thinking is a large part of what makes a model capable. Turning it off is meant for cases where speed matters more than accuracy. The option also isn't universal: among Opus 5.5, Sonnet 5.5 and Haiku 5.5, only Haiku 5.5 can disable thinking, and Sonnet 5.5's lowest setting is `between_tools`, which turns off up-front thinking. Both settings work only at `high` effort or below. Run your own eval first to see whether accuracy survives the change.